**Using the SDK thread helper for Claude message threads. Paused turn. What do I call?**

Call the helper's send method with no messages. A response with `stop_reason: "pause_turn"` on a message thread (beta) is resumed by a continue request with an empty `messages` list, and the helper builds that for you. If the request gets a 404 error, the helper also replays the conversation on its own.

The method is `send()` in general, `Send()` in Go and C#, and `send_message()` in Ruby. In Python, where `thread` came from `client.beta.messages.thread(...)`:

```python
resumed = thread.send()
```

Passing a new `user` message here would be a mistake, because the API rejects one while the turn is paused. Other steps apply when the request enables the Resumable Messages beta.